**Q: I've got a few routines that my users repeat a lot, and I'd love for them to kick one off whenever they want. I was going to make each one an MCP tool. Good plan?**

Prompts are the better fit. In MCP (Model Context Protocol), a prompt is a predefined workflow, and prompts are ideal for implementing workflows that users can trigger on demand. Your users decide when to run one through the interface, for example with a button click, a menu selection or a slash command. A tool would hand that decision to the model, because tools are functions that Claude decides when to call. Since you want the person to choose the moment each routine starts, define the routines as prompts on your MCP server.